**`btgt_` IDs in the Claude Tag API**

A `btgt_` ID identifies a Bundle target, one attachment of a named set of access to a place in Slack. Every target also has `created_at` and a `type`. Type `slack_channel` comes with an `slch_` ID in `slack_channel_id`, and type `slack_workspace` comes with an `slws_` ID in `slack_workspace_id`. A workspace target covers that workspace's channels as well. The Claude Tag API is in beta and available to Claude Enterprise organizations only.